**Honk, Fleetshift and Backstage: how Spotify connected a coding agent to its platform**

Three named systems appear in Spotify's account of its work with coding agents, and each has a distinct role. Honk is a background coding agent that Spotify built itself, and it runs on the Agent SDK. Fleetshift is Spotify's migration platform. Backstage is Spotify's software catalog. Spotify plugged Honk into both of the latter, so the agent is connected to the company's platform for migrations and to its catalog of software.

The setting for this work was one of heavy AI use. According to the description of Spotify's Code with Claude session, 96% of the company's engineers were coding with AI, and pull request (PR) frequency had risen by 60%. The description concluded that writing code was no longer the limiting step at Spotify and that the constraint now lay in orchestrating code.

Building Honk taught Spotify something about standardization. In the words of the session description, Spotify learned that "the same standardization that makes teams effective makes agents effective too." The claim is Spotify's own, drawn from its experience with Honk. It treats engineering teams and coding agents as two beneficiaries of the same thing: standardization that helps human teams at Spotify also helps an agent such as Honk.